A stack limit of 540 KB or more is required on macOS and Linux from Claude Code 2.1.339. A Linux machine that meets it may still be unable to start the tool if `vm.overcommit_memory=2` is set, if `ulimit -d` has certain values below 7 GB, or if it runs as x64 under Rosetta with the cache on. Setting `BUN_INSPECT` has no effect, and most `BUN_OPTIONS` flags don't either. These changes shipped in the release that moved the binaries for all platforms to ahead-of-time compilation.